**My `plugin.register` check looks for `'$.process.run'`, copied from the `claude plugin validate` output, and it never matches. Why?**

The prefix is the problem. Claude Code sends a policy mod the `plugin.register` event each time another mod is about to load, and its `e.uses.calls` field lists the mods API methods that the mod calls as `namespace.method`, without the `$.` that `claude plugin validate` prints. Match `process.run`:

```javascript
const blocked = e.uses.calls.filter((call) => call === 'process.run')
```

You will usually pair that with `e.tier`, which says where the loading mod would run: `prepend`, `user`, `append`, or `builtin`. Every mod that a person installs is `user`, so testing `e.tier === 'user'` limits your check to those.